With a meeting about to start, an HR director wants to try a few commands and is unsure whether to spend time describing her company's stance on offers and terminations first.

Part 2 of the cold-start interview in the employment-legal plugin, from Anthropic's claude-for-legal repository, covers review triggers and opens with a choice: "Do you want to build your positions now?" Building them takes about 3-4 minutes. According to the skill, the step makes three review skills much better, namely hiring-review, termination-review and policy-drafting, because they will know the user's stance and fallbacks instead of generic ones.

The step is optional. If she skips it, the review skills use defaults and tell her when they hit a position she has not set. She can move on to the other commands with that limit in mind.